Copying the last part of a GitHub address into an install command usually works for one developer, so she tried it for a pottery-studio class planner and typed `anthropic-sdk-csharp` as the package name. That is the name of the repository, which differs from the name of the package.

The Anthropic C# SDK, the official library for calling the Claude API from C#, keeps its code in the GitHub repository `anthropics/anthropic-sdk-csharp` (https://github.com/anthropics/anthropic-sdk-csharp). On NuGet the package is called just `Anthropic` (https://www.nuget.org/packages/Anthropic), and that is the name to install:

```bash
dotnet add package Anthropic
```

The library requires .NET Standard 2.0 or later. One caution applies to older releases: the `Anthropic` package is the official SDK as of version 10+, while versions 3.X and below were the community-built tryAGI SDK, which has moved to `tryAGI.Anthropic`.